**Q: A vendor sent me a link to their MCP server, but they aren't listed in Claude's directory. Can I still add it, and can I assume Anthropic has checked it?**

You can add it, but don't assume it has been checked. Claude accepts any third-party connector as a custom connector as long as you have the URL of its remote Model Context Protocol (MCP) server, so a listing in the Connectors Directory isn't required. The caution is that custom connectors allow connections to unverified services, and Claude can access those services and perform actions within them. Review the security and privacy guidance for custom connectors before adding the vendor's server. On a Team or Enterprise plan, an Owner normally adds it for the organization.